**I copied my runner alert, `last_poll_age_seconds > 60`, over to the Claude Code self-hosted orchestrator. Same metric name, so the same rule works, right?**

The names match, but the two metrics behave differently. On the runner, which executes cloud sessions, the age counts from the last successful poll. On the orchestrator, which starts runners as sessions queue, `claude_code_self_hosted_orchestrator_last_poll_age_seconds` counts from the last poll attempt, whether it succeeded or failed. To catch failing polls, pair it with `claude_code_self_hosted_orchestrator_connected`, which drops to `0` after any failed poll.

The threshold changes too. The orchestrator's poll loop waits on hook execution, so alert above `--hook-timeout` plus a margin, around 90 seconds at defaults, rather than a flat 60. Self-hosted environments are in public beta on Team and Enterprise plans.